**Pointing users to the right PDF pages**

An application that wants to tell users which pages of a PDF Claude referenced can take the range straight from the citation. With citations enabled for Claude on Google Cloud's Vertex AI, each PDF citation records the page on which the quoted text starts and the page on which it finishes. The beginning is reported in `start_page_number` and the end in `end_page_number`. Plain text documents are located by character position rather than by page.